"Does this model take `effort`, and which levels does it offer?" "Is this feature available on Vertex AI?" "What happens if my request omits `thinking`?" Questions like these arise while profiling Claude API costs, and they share one trait: the answer depends on the release. A remembered answer may describe an earlier state of the model or of Bedrock, Vertex or Foundry support. The reliable route for defaults, parameter support and platform availability is a fresh lookup in up-to-date Claude Platform documentation or a query to the live Models API.